**Questions and answers on the Claude Design move into Claude**

*What did Anthropic announce?*
On December 14, 2026, the Claude changelog reported that Claude Design, Anthropic's product for creating designs with Claude, is now built into Claude itself. A user can take an idea and turn it into a design without leaving the Claude conversation where it began. Before that date, Claude Design had a separate site, claude.ai/design, which is now closed.

*Which plans can use it?*
Claude Design is offered on Free, Pro, Max, Ultra, Team, and Enterprise plans.

*Are projects from claude.ai/design lost?*
They can still be saved if the owner acts in time. Anyone who has projects left from that site can find instructions in the Help Center, which covers two options: moving the projects or downloading them. Both must be done before the projects are deleted.

*Do old chats come along into Claude?*
No. Chats from claude.ai/design do not transfer, and they can no longer be read.

*What about comments?*
Comments from the closed site are treated the same way as chats. They were not carried over to Claude and are now unreadable.

*How do the three kinds of old content compare?*

| Content from claude.ai/design | Status after the closure |
|---|---|
| Projects | Can be moved or downloaded before deletion; see the Help Center |
| Chats | Do not move over; can no longer be read |
| Comments | Do not move over; can no longer be read |